**We're retiring the service behind one of our Anthropic organization webhook URLs. My teardown script clears the event list. Is that the right way to shut it off?**

No, that script leaves deliveries running. For organization webhooks (beta on the Claude API), an update with an empty `enabled_events` list changes nothing about the subscription: the endpoint holds on to the event types it already had.

There are two ways to stop deliveries. To keep the endpoint but silence it, send this body to `POST /v1/organizations/webhooks/{webhook_endpoint_id}`:

```json
{"state": "disabled"}
```

To remove it, call `DELETE /v1/organizations/webhooks/{webhook_endpoint_id}`. Deleting suits a retired service better, because disabled endpoints still count toward the organization's limit of 32.